**Q: Whenever I open `/plugin` or run `claude plugin update`, Claude Code warns that an entry in `known_marketplaces.json` is ignored. How do I make that go away?**

A plugin marketplace is already registered under another spelling of a reserved name, so its entry has stopped loading. `/plugin`, `claude plugin install`, and `claude plugin update` all warn about it:

```text
known_marketplaces.json has an entry named "claude.code.plugins", another spelling of the reserved marketplace name "claude-code-plugins", so it is ignored. Remove it with: claude plugin marketplace remove claude.code.plugins
```

Either run the `claude plugin marketplace remove` command that the warning gives, or delete the entry from `~/.claude/plugins/known_marketplaces.json`. To use the marketplace again, rename it to a name that doesn't spell a reserved name and add it again.